**Q: Can we pilot EFS with one team and leave our existing Legacy ZDR workspaces alone?**

Yes. Claude Platform enables Enterprise Frontier Safeguards (EFS, in beta) workspace by workspace, so adopting it doesn't require a switch for the entire organization. Turn it on in the pilot team's workspace, and the others stay as they are, including those on Legacy ZDR (Zero Data Retention).

The steps differ if you have Legacy ZDR on Claude Platform on AWS or on Claude Models on Google Cloud (Anthropic managed). On those two platforms, you create a new workspace and select **Enterprise Frontier Safeguards** during creation. That new workspace is where the pilot team would run its traffic.